A market research firm has a Go pipeline that sends survey answers to Claude in bulk, waits for the job to end, and collects the output. An engineer is porting it so the jobs can use a beta feature, and needs a checklist of struct names to rename.

The pipeline uses the Message Batches API, which processes Messages API requests asynchronously. Beta batches in the Claude Go SDK go through `client.Beta.Messages.Batches` and use `Beta` twins of the regular types, including these:

- `BetaMessageBatchNewParams` describes the whole batch and carries `Betas`.
- `BetaMessageBatchNewParamsRequest` is one request in the batch.
- `BetaMessageBatchNewParamsRequestParams` holds that request's params.
- `BetaMessageBatchGetParams` is passed when polling the batch.
- `BetaMessageBatchResultsParams` is passed when retrieving results.
- `BetaMessageBatchSucceededResult` is the result type for a successful request.

Each name is the non-beta name with `Beta` in front.